The Rate Limits API in the Claude Admin API supports headroom reviews and workspace automation. For headroom, compare the limits it returns with past usage from the Usage and Cost Analytics API. For automation, a provisioning system can check that workspace overrides (limits stored on a specific workspace) match what it expects, and it can set or clear each workspace's limits without anyone editing them in the Claude Console.